A travel booking company collects hotel reviews in many languages and wants travelers to search them by meaning. One developer cares most about result quality, another about response time and the monthly bill, and they cannot agree on which model should turn the reviews into vectors.

Because Anthropic offers no embedding model, its guide covers Voyage AI by MongoDB, whose latest generation of text embedding models spans this trade-off. `voyage-4-large` gives the best general-purpose and multilingual retrieval quality. `voyage-4` is optimized for general-purpose and multilingual retrieval quality while balancing quality and efficiency. `voyage-4-lite` is optimized for latency and cost.

If quality wins the argument, the team picks `voyage-4-large`; if speed and spending win, `voyage-4-lite`; `voyage-4` is the balanced choice. All three use `embed()` in the `voyageai` Python package, so the model name is what changes:

```python
import voyageai

vo = voyageai.Client()
reviews = ["Quiet room, great breakfast", "Chambre calme et propre"]
result = vo.embed(reviews, model="voyage-4-large", input_type="document")
```